Anthropic's sample text for reducing unnecessary check-ins is meant for the end of a Claude Opus 5.6 system prompt. It covers three things: when the model should continue, when it should check in, and when a user's permission is enough. Developers can try it if an agent is more cautious than they need, for example when it pauses over a minor side effect or takes another agent's warning as a rule and leaves the work unfinished. Its effect varied by task in Anthropic's testing, so it should be tested first.